Lucía has filled in the parameters for a tool on her Python MCP server, one that looks up library loans, and wants to fire it from the browser. Her study notes name a specific button, but the label on her screen is different and she hesitates to click it.

The two labels belong to two versions of the MCP Inspector, the browser-based tester included in the Python MCP SDK. Version 1 called the button "Run Tool", the name seen in the pictures and video of the Claude Academy course "Building with the Claude API". Version 2 calls it "Execute Tool". Because `mcp dev mcp_server.py` now starts version 2 (which needs Node.js 22.19 or later), "Execute Tool" is the one Lucía clicks. The inspector then runs the tool and displays its result.